"Do I need one tool definition for clicking, another for typing and a third for magnifying small text?" asks a developer who wants Claude to operate a print shop's layout software.

No separate definitions are needed. Claude Platform's computer use tool is an Anthropic-defined client toolset, meaning a bundle of tools that Anthropic specifies and the developer's application executes. A single entry in the `tools` array of a Messages API request enables it:

```json
{"type": "computer_toolset_20260801"}
```

That entry gives Claude 17 member tools, among them `screenshot`, `left_click`, `type` and `zoom`. The print shop developer still supplies the desktop and the code that performs the actions, because the application runs every call in an environment that the developer controls. When Claude asks for `zoom`, for example, the application executes it against the layout software and returns the result.